A QA engineer has tried her company's new AI coding agent on one small bug and liked the result, but she learns best from structured material and has no training budget. She can spare about an hour on Friday afternoon.

For new Claude Code users in her position, the Claude Code communications kit points to a free one-hour course at https://anthropic.skilljar.com/claude-code-in-action. The link appears in the kit's Slack/Teams launch announcement, labeled "Free 1-hr course," next to the Quickstart and VS Code links. An administrator sending that announcement can leave it in so that everyone has it from day one. To have Claude Code ready alongside the course, she downloads Claude Desktop, signs in with her company account and opens the Code tab. Questions that come up afterward go to her company's `#claude-code` channel.